A risk officer objects when engineering proposes that fewer people sign off on code changes, since it sounds to her like accepting more danger. The authors of Anthropic's "The path to an AI-native SDLC" (December 17, 2026) call that reading a common misconception. They say moving more changes toward fewer human approvals should be the stated goal, because bottlenecks remain if every change gets the same level of review.

Their approach focuses reviewers on the changes that carry the most risk and lightens review on lower-risk changes as the data supports it. Order matters. Stronger safeguards come first: guardrails that monitor changes, and AI that reduces the burden on reviewers, for example with code review. Approvals are reduced only after that. The officer can ask engineering to show those safeguards and the supporting data before any sign-off is removed.